**Computer use and browser use toolsets: models and platforms, August 2026**

The toolsets `computer_toolset_20260801` and `browser_toolset_20260801`, for computer use and browser use respectively, supported the same five models: Claude Fable 5, Claude Mythos 5, Claude Opus 5, Claude Sonnet 5, and Claude Opus 4.8. Availability on the Claude API began August 19, 2026. Google Cloud followed on August 20, 2026, and requests there used the same `tools` entries as on the Claude API.